Requests like "mark Acme as Tier-1" or "add Acme to my DACH-Enterprise list" signal that a user wants to action a company in Leadfeeder. In the Leadfeeder plugin for Claude, such requests lead to the company being tagged and/or placed on a Leadfeeder list. The skill that carries this out is `add-to-pipeline`, known as Add to Pipeline, one of the plugin's six skills.